**Clean smoke test, so is my tool loop done?**

*Pointed our agent at Claude Opus 5.6 and saw zero errors. It uses server tools plus our own functions. Can I ship?*

Review the loop first. Claude Opus 5.6 calls server tools (run on the API's side) and client tools (run by your application) in the same response more often than Claude Opus 5.5 does. This is a behavior difference, so it can affect your application even when the API returns no error.

If the loop was written expecting only one kind of call per response, that's the assumption to examine. The check matters to applications that use both kinds of tools, as yours does.